**How big is each data file in the Claude and MongoDB RAG tutorial, and do I have to load the entire news dataset?**

Each Parquet file of the tech-news-embeddings dataset holds approximately 45,000 data points, and you load only part of the dataset. The Claude Cookbook tutorial "How to build a RAG system using Claude and MongoDB" (March 6, 2024) groups a subset into a single pandas DataFrame assigned to the variable `combined_df`. In the Python notebook's URL list, only `0000.parquet` is active, while `0001.parquet` through `0005.parquet` are commented out and can be uncommented to load more. A later step trims `combined_df` to 500 documents for the demo because of the VoyageAI API rate limit.